**scArches in the scvi-tools skill**

Anthropic's knowledge-work-plugins repository on GitHub contains a bio-research plugin, and one of that plugin's skills covers scvi-tools. Among the skill's files is `scarches_mapping.md`, a guide to using scArches to map query single-cell data onto pre-trained reference models without retraining from scratch. The *reference* is the existing atlas or model, and the *query* is the new dataset to be placed onto it.

The name scArches stands for single-cell architecture surgery. The guide lists four things that it enables: mapping new data to existing reference atlases, extending models with new batches or studies, transfer learning without full retraining, and preserving the reference structure while the query is integrated.

Reuse of the reference happens in one call:

```python
query_model = scvi.model.SCVI.load_query_data(
    adata_query,
    reference_model
)
```

This creates a query model initialized with reference weights. According to the guide, the query model inherits the reference architecture and the reference encoder weights, which are frozen by default, while the decoder is fine-tuned for the query.

The guide also marks out where scArches fits and where it does not. Query mapping is its recommendation for placing a query on an existing atlas, and model surgery is its recommendation for extending an atlas with new data. When no pre-trained model is available, the advice is to train scANVI from scratch. When the query is very different from the reference, the advice is to consider retraining.